**A partner team's eval for their Claude API agent makes choices I'd never make. I drafted feedback saying "this is wrong, change it." Too blunt?**

Rework it. The author almost always has context you lack, such as a constraint, a deadline or a deliberate trade-off, and that may explain what looks like a mistake from outside. An audit exists to surface things worth a second look, not to grade their work. Write each finding as an observation: state what you saw, why it might matter, and one concrete change, then let them decide. Phrases such as "something worth looking at is...", "you might consider..." or "one thing that can cause trouble here is..." fit better than "this is wrong."